How memory gets written after a turn varies by path in the reference agents of anthropics/commerce-agents. On the hosted path, `save_memory` is the only way to write. The SDK host calls the runtime, and the Messages API runtimes run post-turn extraction through `update_memory`. The input to extraction is the last exchange's user and assistant text, supplied by `transcript_text` in `commerce_common/turn.py`. If the subject of the memory has been purged meanwhile, the batch of facts is dropped by `extract_and_store`.